# Post-incident review: paused sessions and a stalled lookup

**System.** A Python worker in our self-hosted sandbox serves a catalog server's MCP (Model Context Protocol) tools to a Claude Managed Agents (beta) agent. The tools are declared on the agent as custom tools, and the worker is the MCP client.

**Finding 1: the two tool lists disagreed.** The declaration script and the worker each connect to the same server, call `await mcp_session.initialize()`, and then call `await mcp_session.list_tools()`. The catalog server paginates that list. Our declaration script covered every page, as it should, but the worker registered tools from only one page. A worker answers only the tools registered with it, so sessions that called an unserved tool paused with the `requires_action` stop reason. The worker must list the same pages that were declared.

**Finding 2: no read timeout.** One lookup hung on the server and the call stalled. Giving `ClientSession` a `read_timeout_seconds` value converts a hung call into an error result.

**Finding 3: missing directory.** A replacement host lacked `/workspace`. The `workdir` has to exist before the worker starts.

**Corrected structure** (imports omitted; `EnvironmentWorker` comes from `anthropic.lib.environments`, and page handling still has to be added around the listing):

```python
async with (
    streamable_http_client(MCP_SERVER_URL) as (read, write, _),
    ClientSession(
        read, write, read_timeout_seconds=timedelta(seconds=60)
    ) as mcp_session,
    AsyncAnthropic(auth_token=environment_key) as client,
):
    await mcp_session.initialize()
    listed = await mcp_session.list_tools()
    mcp_tools = [async_mcp_tool(tool, mcp_session) for tool in listed.tools]
    await EnvironmentWorker(
        client,
        environment_id=environment_id,
        environment_key=environment_key,
        workdir="/workspace",
        tools=lambda env: [*beta_agent_toolset_20260401(env), *mcp_tools],
    ).run()
```

The `.run()` call sits inside the `async with` block, which keeps a single MCP session open for as long as the worker lives.